Developers using Claude Managed Agents can count on knowing precisely which prebuilt tools they get. The reason is that the toolset is static and versioned, so a change to the underlying tools results in a new toolset version. The version is part of the type name, and it appears as the suffix `_20260401` in `agent_toolset_20260401`.